**AI changes every few months. Won't the 4D Framework be obsolete by the time I graduate?**

It isn't expected to be. One key takeaway of the 4D Framework lesson in Claude Academy's AI Fluency for Students course is that the four competencies remain relevant regardless of how AI technology evolves. Those competencies of the AI Fluency Framework are Delegation, Description, Discernment and Diligence. They cover problem awareness, platform awareness and task delegation, then communication with an AI, critical evaluation, and responsible, transparent and accountable use. The lesson also presents AI Fluency as something that matters for both your academic and your professional future.